The owner of a comic-shop inventory tool finishes the workspace form, sees that an identity for her app now exists, and tells her partner that they can go live tonight.

That is premature. She had no approved user profile, and the Claude Console asked about her end users while she set up Enterprise Frontier Safeguards (EFS). Choosing **No** with EFS selected does one job: it creates or selects the user profile that will cover the whole application. Anthropic's approval is a separate step, and she has to wait for it.

To check on progress, she asks her Anthropic account team, or the Anthropic sales team if she doesn't have one. Once the approval arrives, test requests come before real traffic. All of this applies on Claude Platform, where her company holds the key and bucket.